**Administrator questions about Claude Code providers**

**Where can I see usage analytics?**
A Claude subscription provides the analytics dashboard on Team and Enterprise and the analytics API on Enterprise alone. The Anthropic Console has both, but contribution metrics require a claude.ai Team or Enterprise organization. Amazon Bedrock, Claude Platform on AWS, both Google Cloud offerings, and Microsoft Foundry have neither.

**Can I use server-managed settings on a cloud provider?**
No. They belong to Team and Enterprise subscriptions and are unavailable on those five providers. The managed settings file works on every provider.

**What else is missing on Microsoft Foundry?**
Every subscription-only feature is missing, along with fast mode, Advisor, Channels, `/design-sync`, and `/import`.

**What about Claude Platform on AWS?**
This route, bought through AWS Marketplace but calling the Anthropic API, lacks the subscription-only features, fast mode, Channels, GitHub Actions, `/design-sync`, and `/import`. It has two things that Amazon Bedrock does not: web search, and the Advisor in Claude Code v2.1.300 or later.

**And Google Cloud (Anthropic managed)?**
Subscription-only features, Channels, GitHub Actions, `/design-sync`, and `/import` are absent. Fast mode runs on Opus 5.5 and later and on Fable 5.2. The Advisor works from v2.1.300, which Google Cloud (Google managed) does not offer.

**Will the Advisor stay?**
It is deprecated and turns off starting in January 2027.